Someone who asks about company data in Claude can get the result as a chart, a dashboard or a data table, shown right in the conversation. The same person can also open their own dashboards inside Claude with working filters. These display features appear in the Claude marketplace listing for the business data agent Coefficient SuperAgent.